Consider a strict tool whose `units` parameter is optional only because a sensible default always exists. On Claude Fable 5.2 and other Claude 5.5-and-earlier models (Claude Mythos Preview too), that choice has a price in structured outputs, as each optional parameter about doubles part of the compiled grammar's state space. Making `units` required and letting Claude write out the default removes that cost. Requiring parameters wherever possible is the remedy for reaching the optional parameter limit and for the message `Schema is too complex for compilation.`